**Platform comparison: which actions switch on Access Transparency**

Access Transparency is a record of Anthropic personnel access to the data that the feature covers. Once on, it can't be turned off, so an administrator working with Enterprise Frontier Safeguards (EFS, in beta) should know which actions trigger it. On each platform below, it turns on for one workspace at a time.

| Action on a workspace | Claude Platform on AWS | Claude Platform, or Claude Models on Google Cloud (Anthropic managed) |
| --- | --- | --- |
| Turn on EFS | Turns it on | Turns it on |
| Attach a customer-managed key | Turns it on | Turns it on |
| Turn off Anthropic Human Review | Not a listed trigger | Turns it on |

The third row is where the platforms differ. Accepting the EFS terms is what enables an Organization Admin to turn off Anthropic Human Review. An admin on Claude Platform or on Claude Models on Google Cloud (Anthropic managed) who uses that ability for a workspace permanently turns on Access Transparency there. On Claude Platform on AWS, the triggers are turning on EFS and attaching a customer-managed key.

The table describes internal use, which is the only use of EFS allowed by default. Offering EFS to your own customers requires Anthropic's approval of your company. A company that offers it follows different Access Transparency rules, and those rules apply only in the organization that carries the customers' traffic.

When you need to know the current state, ask your Anthropic account team, who can tell you which of your organizations and workspaces have Access Transparency.